Some matches survive a correct upgrade to the `anthropic` Python SDK 1.x, so the repeated search for old patterns is judged by whether every result can be explained. A module may call `httpx` for work that never touches the SDK. A name may begin with `Raw`. A helper method may take a model class, as below. These three, unrelated `httpx`, `Raw*` names and helper `output_format=Model`, are examples of valid reasons.

```python
with client.messages.stream(..., output_format=Order) as stream:
    message = stream.get_final_message()
```